**`escalated_to_human` events and the override count**

`escalated_to_human` is the `event_type` in the `audit_events` collection that the Claude Cookbook's MongoDB Atlas fraud-review example, a Claude Managed Agents agent in Python, filters on to find human overrides. An override is such an event whose `human_decision` differs from its `recommended_decision` inside `event_data`. The count is 1 with `AUTO_APPROVE`, the example's unattended-review flag, and 0 in an interactive run where the reviewer agrees on every escalation. Here `audits` holds the run's audit documents.

```python
overrides = [
    a
    for a in audits
    if a["event_type"] == "escalated_to_human"
    and a["event_data"].get("human_decision") != a["event_data"].get("recommended_decision")
]
```